Private address access and vault credentials are two details to check when you reconnect an MCP server in self-hosted Claude Managed Agents. If the MCP server runs inside your network, verify that your Managed Agents server is allowed to reach a private address. If the failure was a `401` error and the tools remain missing, start a new session and give it a vault that holds the credential for that MCP server.